Suppose a Claude Code mod returns a key from its `settings.read` hook and the value never takes effect. One possible cause is that Claude Code asked for settings and the request was refused. In that case it discards the answers of all mods' `settings.read` hooks at once and keeps the values that came from the settings sources. The debug log, which you get by starting Claude Code with `--debug`, marks this situation with the text `settings.read: refused to the engine`.